**`deploymentMode` and `disableDeploymentModeChooser` when returning to MDM**

`deploymentMode` set to `3p` and `disableDeploymentModeChooser` set to `true` are the two values that return Claude Desktop devices from the Enterprise Admin Console to MDM or bootstrap delivery. Put them in your earlier profile and deploy it. Each device returns to the profile's configuration at the app's next launch. Leave a key that restricts the deployment mode in the profile afterward, because on Claude Desktop 2.37337.0 or later a device without one goes back to the console's configuration at its next launch without asking the user.